**Advisor tasks with built-in review**

Onboarding a client, getting ready for a meeting and following up afterward, reviewing a portfolio, producing a proposal and running a compliance review are all advisor tasks that Claude can be tailored to handle. According to Anthropic, these workflows come with review steps and audit trails already included. The tailoring is done by a plugin, a bundle of skills installed in Claude, named Claude for Financial Advisors.